**Q: We're in an AWS organization with plenty of policies. Does that automatically mean a policy exception before we can connect our bucket to Claude's Enterprise Frontier Safeguards?**

Having policies isn't the trigger. For customer-owned storage in Enterprise Frontier Safeguards (EFS, in beta), only one kind matters: a resource control policy (RCP) that denies AWS STS actions to principals outside your organization. Ask the team that manages your organization's policies whether one exists.

If it does, Anthropic's AWS account `804820989669` needs an exception. Anthropic reaches the bucket by assuming IAM roles that you create, and under such an RCP, AWS refuses those requests no matter what the roles' trust policies allow.

If no RCP denies STS that way, leave the policies alone and move on to creating the bucket and its KMS key.